**How to lint a Safety Case response file before writing it**

With Enterprise Frontier Safeguards (beta), a response file reports what your team found after investigating a Safety Case, Anthropic's request to review a set of messages. Checking it locally pays off for two reasons. Anthropic never reports an invalid file, and feedback is slow: `review-responses/` is checked on a schedule, so you allow a day before drawing conclusions.

This Python function uses only the standard library and covers some of the rules:

```python
import json

REQUIRED = {"schema_version", "case_id", "submitted_at", "determination"}
ALLOWED = REQUIRED | {"policy_categories", "verdicts"}

def lint(raw: bytes, file_id: str) -> list[str]:
    if raw.startswith(b"\xef\xbb\xbf"):
        return ["byte order mark"]
    doc = json.loads(raw)
    problems = []
    if REQUIRED - doc.keys():
        problems.append("missing field")
    if doc.keys() - ALLOWED:
        problems.append("unlisted field")
    if doc.get("case_id") != file_id:
        problems.append("case_id differs from file name")
    count = len(doc.get("policy_categories") or [])
    if doc.get("determination") == "violation" and not 1 <= count <= 4:
        problems.append("violation needs 1 to 4 categories")
    if doc.get("determination") == "no_violation" and count:
        problems.append("no_violation takes no categories")
    return problems
```

1. Run `lint`, then check the rules it skips, such as the 256 kB limit, duplicate keys, `verdicts` entries and the bucket's default encryption.
2. Have a reviewer confirm the finding itself. Anthropic counts the first valid response it reads, and you can swap the file only until that read happens.
3. Write the file to `review-responses/<case_id>.json` (`<organization ID>/review-responses/<case_id>.json` in Google Cloud Storage).
4. If the Safety Case file's `status.type` remains `open` a day later, go through the full rules again and replace the file.

After the Safety Case closes, it never reopens, and later files are ignored.